Unblocked, according to its Claude marketplace listing, reasons across six kinds of material that belong to a software team: code, conversations, issues, docs, product systems and production systems. The listing gives the purpose of this reasoning as letting agents "complete work correctly with less human intervention." This is Unblocked's own description of the plugin, which it presents as a context layer for agentic software development.